**Is connecting a service to Claude all-or-nothing?**

*I've been holding off on connectors because I figured authorizing one hands Claude blanket control of the app. Can I limit it?*

You can. Connecting Claude to an external service does grant real access: Claude can read data in that service and sometimes modify it. The access is scoped, though, meaning the permissions are specific to what the connector needs.

You also get finer control than a single yes or no. Individual permissions can be toggled on and off within each application's menu. When you set up a web connector, the kind that links Claude to a cloud service, you review the specific permissions Claude is requesting before you authorize them, so read that list to see what you're agreeing to.